**Q: Just received our Compliance Access Key. What's a quick terminal test that lists cloud sessions, and what should the reply look like?**

With a Claude Enterprise organization and the `read:compliance_user_data` scope on the key, this cURL call lists Claude Compliance API remote sessions created since June 1, 2026:

```bash
curl --fail-with-body -sS -G \
  "https://api.anthropic.com/v1/compliance/apps/sessions/remote" \
  -H "x-api-key: $ANTHROPIC_COMPLIANCE_ACCESS_KEY" \
  -H "anthropic-version: 2026-10-21" \
  --data-urlencode "created_at.gte=2026-06-01T00:00:00Z" \
  --data-urlencode "limit=100"
```

The reply is a JSON object rather than a bare array. Its `data` array holds the sessions, each with an ID such as `cse_01WpQrStUvXyZaBcDeFgHjK6`, and its `next_page` field holds the pagination token. Send a non-null token back as the `page` parameter to continue. Expect metadata only, since transcripts come from the separate messages endpoint.